**Q: I'm only on the free version of Claude. I assumed you had to be a paying subscriber, probably on Pro or higher, before the same email could be used for a Console account too. Is that right?**

That assumption is mistaken. A Claude account sits on one of five plans: free, Pro, Max, Team, or Enterprise. Whichever of the five you are on, it can exist alongside a Claude Console account, which is the account for accessing the Claude API, and the two can share one email address. Your free account qualifies just as a Pro or Enterprise account does. In every case the Claude account and the Console account run independently.